**Which platforms support Claude structured outputs?**

*Last I heard, schema-constrained output from Claude was a beta thing on Anthropic's own API. We run on a cloud provider. Are we left out?*

That picture is out of date. Structured outputs, the feature that makes Claude's output follow a JSON schema, has stable status on each of these platforms:

- Claude API
- Amazon Bedrock
- Amazon Bedrock (bedrock-runtime)
- Claude Platform on AWS
- Claude Models on Google Cloud (Anthropic managed)
- Claude Models on Google Cloud (Google managed)
- Microsoft Foundry

So AWS, Google Cloud and Microsoft Foundry users are covered. Check your model as well: supported ones include `claude-opus-5-6`, `claude-sonnet-5-6` and `claude-haiku-5-5`.